Rerunning the setup of the Claude Cookbook's Text to SQL notebook (September 23, 2024) does not recreate or repopulate a test database that is already there. It prints "Database already exists. Skipping creation and population." If the SQLite file is absent, the Python code connects with `sqlite3.connect`, makes the tables by passing `CREATE TABLE IF NOT EXISTS` statements to `cursor.executescript`, and loads 10 fixed departments plus 200 random employees. The employee rows, collected in the list `employees_data`, are inserted like this:

```python
cursor.executemany("INSERT INTO employees VALUES (?,?,?,?,?,?)", employees_data)
```

The check that chooses between the two paths, with `DATABASE_PATH` set to `"data/data.db"`, is:

```python
if not os.path.exists(DATABASE_PATH):
```